**Q: If Claude runs `cd dir &&` before an `rm -rf`, Blast Radius measures inside `dir` and not my starting folder. Correct?**

Correct. When a command line changes folder first, the Blast Radius mod for Claude Code measures what the risky command would touch in the new folder. It follows three ways of moving: `cd dir &&`, `pushd`/`popd`, and `git -C dir`.

Parentheses are handled as the shell handles them. A `cd` inside `( ... )` applies only inside those parentheses, so it doesn't change the folder used to measure a risky command that comes after the closing parenthesis.